A comic-book publisher's script-formatting assistant often works through a whole issue for a long stretch. The developer only changes its prompt at 3 a.m., when nothing is running, and dreads the day a new prompt turns out worse.

Versioning in Claude Managed Agents removes both worries. Each changing update (`POST /v1/agents/{id}`) creates a new immutable version of the agent, and sessions (the stateful interactions doing the work) that are already running on the old version are not broken by it. The prompt can change at midday.

Rollback uses the same mechanism. Suppose version 5 regresses and version 4 was fine. New sessions get pinned to 4 while the developer debugs, shown here in the Python SDK:

```python
session = client.beta.sessions.create(
    agent={"type": "agent", "id": agent.id, "version": 4},
    environment_id=environment_id,
)
```

Without the pin, new sessions would resolve to the latest version.